**Claude Code session got denied by our org's security server. How to recover?**

When Inference hooks (the Claude Enterprise feature where your organization's AI security server allows or denies prompts) deny a request in Claude Code, you need to remove the denied content from the conversation, because every request resends all of it.

1. Run `/rewind`.
2. Pick the prompt that first brought the content into the session.
3. Choose **Restore conversation** if you're asked.
4. That prompt comes back to the input field. Edit it or clear it.

The target is the prompt where the content first entered the conversation. If you'd rather start over than rewind, run `/clear`.